Nadia has just set `disableRemotePreviewScripts` to `true`, which stops scripts in SSH and WSL HTML previews in Claude Desktop's Code tab, and she is drafting an announcement to head off help desk tickets.

Her first line asks everyone to restart Desktop to make sure that the setting applies. Then she lists what people will notice. In the Browser pane, SSH and WSL previews no longer run scripts, so charts and tables drawn by scripts stay empty. In the file pane, an HTML file from those sessions appears as code with the message `HTML preview isn’t available here, so this file is shown as code.`

Some users may see a change sooner. If Desktop picks up the setting before the restart, Browser pane previews that are running scripts close, with a message beginning `This preview closed because scripts are turned off for previews.`